While filling in the README for an open-source static-site generator's release helper, a maintainer reaches the part that explains where shell commands execute and how the feature is classified for data handling.

The helper uses the Claude bash tool, meaning `/v1/messages` with the `bash` tool included. It is a client-side tool that runs in the developer's own environment. Claude only names a command in a `tool_use` block, and the application executes it and returns the output in a `tool_result` block.

Two statuses apply. The bash tool is eligible for zero data retention, with restrictions that apply to Covered Models, so the README should carry that qualifier. It is also eligible for HIPAA readiness.

Command output does go back to Claude in the next request, so the application should redact credentials and other secrets from it before returning it.